A regex-teaching site uses the Claude API to turn English descriptions into patterns. Its eval, a scored set of test cases, comes from a pipeline that writes a description, sample strings and an expected pattern. The developer notices that case 212 has lost its backslashes, so its expected pattern matches nothing. She is about to retype it by hand.

For generated eval cases, the rule is "fix the generator, not the filter." A flaw in one case that a pipeline produced is a symptom of a fault upstream. Here some step of the pipeline drops backslashes, and other cases passed through that same step. Patching case 212 would leave those siblings in the set with the same bug. She should trace the lost characters to the step responsible, adjust the generator there, and regenerate the cases.